An environment that can't produce zoom images should keep Claude from being offered the `zoom` action, which the computer use toolset enables by default. Suppose the same application also wants a prompt caching breakpoint where the toolset is defined. One entry in the Claude API `tools` array covers both needs:

```json
{"type": "computer_toolset_20260801", "configs": {"zoom": {"enabled": false}}, "cache_control": {"type": "ephemeral"}}
```

Withholding `zoom` is the job of `configs`, and the breakpoint comes from `cache_control`.